**Q: What do I need installed before I can run the assistant-ui spreadsheet analyst quickstart for Claude Managed Agents?**

You need Node 22 or later (check with `node --version`) and an Anthropic account with Managed Agents access. In the `managed-agents/assistant-ui` directory of anthropics/claude-quickstarts, install the dependencies:

```bash
npm install
```

The project's `.npmrc` pins the public npm registry so that a machine-wide mirror configuration doesn't get in the way of the `@assistant-ui` packages.

The setup checklist places authentication and provisioning with `ant apply agents environments` between installing and running. Once those are done, start the app with `npm run dev` and open http://localhost:3000.